**I'm colorblind and I flip my terminal between light and dark during the day. What are my color options in Claude Code?**

Open `/theme` to change the color theme. It lists colorblind-accessible themes, labeled daltonized, alongside ordinary light and dark variants. For your switching habit there is an `auto` option, which matches your terminal's light or dark background. ANSI themes are a further choice; they use your terminal's own color palette.

Custom themes appear in the list too, whether they come from `~/.claude/themes/` or from plugins. If nothing fits, select **New custom theme…** to create your own.